**Two create calls for a GitHub-capable subagent**

Equipping a delegate with an external tool server takes two Python SDK calls in Claude Managed Agents (beta). The delegate comes first, since the lead refers to its ID:

```python
research_agent = client.beta.agents.create(
    name="researcher",
    model="claude-haiku-5-5",
    mcp_servers=[
        {"type": "url", "name": "github", "url": "https://api.githubcopilot.com/mcp/"},
    ],
    tools=[{"type": "mcp_toolset", "mcp_server_name": "github"}],
)

lead_agent = client.beta.agents.create(
    name="lead",
    model="claude-opus-5-6",
    tools=[{"type": "agent_toolset_20260401"}],
    multiagent={
        "type": "multiagent_20261001",
        "subagents": {
            "type": "enabled",
            "predefined_agents": [{"type": "agent", "id": research_agent.id}],
        },
    },
)
```

The researcher gets the server from `mcp_servers` and its toolset from `mcp_toolset`, while `predefined_agents` links it to the lead. Amazon Bedrock doesn't accept `multiagent_20261001`.